Eight closed deals worth $91M in total transaction value was the first-year result for an investment bank staffed then with two bankers. Anthropic's case study on the firm also reports a workload of 5 to 8 simultaneous deals per banker and 2 to 3 meetings a day with new potential clients, prepared with AI-generated materials. The firm is OffDeal, and the Claude-based agent supporting its bankers is named Archie.